An agent in Claude Managed Agents that needs just a few built-in tools, such as a shell and file reading, can be limited to exactly those. Switch the default off, then enable each wanted tool separately. The off switch is `enabled: false` in the `default_config` of `agent_toolset_20260401`, and the opt-ins go in `configs`. Place this entry in the `tools` array:

```json
{"type": "agent_toolset_20260401", "default_config": {"enabled": false, "permission_policy": {"type": "auto"}}, "configs": [{"name": "bash", "enabled": true}, {"name": "read", "enabled": true}]}
```